**Objection and reply: "Our current model's outputs are free gold answers"**

*The objection.* A team plans to move its Claude API application from an incumbent model to a successor. Production logs already hold many incumbent responses. Using them as the eval's gold (reference) answers and scoring by similarity costs nothing to set up, so why not do it?

*The reply.* Reference-match scoring rewards closeness to the reference. When a model wrote the reference, a high score means the candidate imitates that model, which is a different property from being right. A migration is the worst setting for this. The incumbent is compared with its own output and looks best by construction, while the successor loses points for every stylistic difference, even where its answer is correct. The rule has no exception: when the question is A vs B, model A's outputs are never the gold.

*"We do not know who wrote our references."* Then the first step is to ask, and to record the answer as a tag. Ground truth is human-written, human-verified, or a model's outputs. For the third origin the tag includes which model, since that name shows whether the references came from one side of the comparison.

*"Some references did come from a model. Is the eval useless?"* Two remedies exist. One changes the scoring: a rubric, which lists what a passing answer needs, or a pairwise judge, which compares two outputs, takes the place of reference similarity. The other addresses the references: a human verifies a sample of them before the eval is used.